Requests to `claude-sonnet-5-5` or `claude-sonnet-5-6` can be retried by the API on another model after a refusal, all within one call. The same holds for `claude-opus-5`, `claude-opus-5-5` and `claude-opus-5-6`, for `claude-mythos-5-1` and `claude-mythos-5-2`, and for `claude-fable-5`, `claude-fable-5-1` and `claude-fable-5-2`. Together these ten IDs make up the supported-model list for server-side fallback, which Claude Platform offers in beta with the header `server-side-fallback-2026-07-01` on the Claude API and on Claude Models on Google Cloud (Anthropic managed).